**Thinking titles: two limits on when they are returned (beta)**

Thinking titles are a beta Claude API feature that shows what Claude is working on. A request asks for them through `display` in the `thinking` parameter:

```json
"display": "titles"
```

Two limits apply. First, titles go only to streaming requests, so a call that waits for the complete response receives none. Second, a streaming request is not promised a title on each thinking block, and some blocks arrive without one.